DeepIP's connector for Claude provides ten retrieval and lookup tools in addition to its search tools. The DeepIP listing in the Claude marketplace gives their names:

```
getChunk
getDocumentMetadata
getFileHistory
getFileHistoryDocument
getGermanCaseLaw
getPatentDetails
getPriorArt
getPriorArtDocument
getPtabDecision
lookupDocumentsByNumber
```

Each of them is read-only retrieval.